Priya is adding video calls to a language-tutoring website. She keeps looking for a class to instantiate for the camera and another for chat, and she finds no constructor to call.

She is not meant to find one. The partner-built Zoom plugin for Claude, in the anthropics/knowledge-work-plugins repository, includes a guide called "Singleton Hierarchy: Navigation Guide" in its video-sdk web skill. It explains that the Zoom Video SDK for Web uses a service locator pattern: a tree of objects that a developer navigates from the root `ZoomVideo` module down to a specific feature. In the guide's words, "You don't construct objects; you traverse to them."

Priya therefore starts at the root and follows the getter methods to the feature she needs:

```js
const client = ZoomVideo.createClient();
const stream = client.getMediaStream();
const chatClient = client.getChatClient();
```